**What rising nulls on an extracted field tell you**

When one field in a Claude-based moderation pipeline starts coming back null more and more often, the usual cause is a description that needs improving, since schema descriptions serve as the extraction instructions. Operators keep an eye on this by tracking how frequently content lands in the verdict that is handed to people for a decision. In the Claude Cookbook guide "Content policy enforcement with Claude", that verdict is `needs_review`: send it to humans and watch its rate.